**If I delete a group's setting on a plugin, do those people lose the plugin?**

Not necessarily. In the Claude Enterprise Plugins API, calling `DELETE /v1/organizations/plugins/{plugin_id}/installation_settings/{target}` with a group's `rbac_group_` ID as `{target}` removes that group's installation setting on an organization-owned plugin. The group's members then fall back to the organization-wide value, or to a setting held by another group they belong to. What they get afterward depends on those remaining values, which can be `required`, `auto_install`, `available`, or `not_available`.

To see the settings the plugin currently holds before you delete one, call `GET /v1/organizations/plugins/{plugin_id}/installation_settings`. Listing uses the `read:plugins` scope, and deleting uses `write:plugins`.